# Questions an infrastructure team asks before running an MCP tunnel for claude.ai

**What exactly would we operate?**
You would run the tunnel stack, a few containers built from Anthropic's published images. It lets members of a Claude Enterprise organization use a private Model Context Protocol (MCP) server from claude.ai. A typical install has a tunnel client (`tunnel-client`), a proxy (`mcp-proxy`) and a setup component (`setup`).

**We have a cluster and some standalone machines. Which tooling applies?**
That depends on where the stack lives. Helm is the method for Kubernetes, and Docker Compose is the method for a Linux host. Both procedures include testing a tool call after the deployment.

**In which direction do the connections go?**
They go outward. The tunnel client connects from your network to Anthropic and stays connected, so your egress rules must permit the stack's outbound connections.

**Our machines reach the internet only through a proxy. Is that a blocker?**
An HTTP forward proxy, which relays outgoing traffic on behalf of internal machines, is supported. The stack can connect to Anthropic through one.

**Does any part depend on a beta API?**
Yes, in one case. When you don't supply your own certificates, `setup` uses the tunnel certificate API, which has beta status. If you use your own certificates, the setup component doesn't use that API.

**What does `setup` do with certificates?**
It creates the proxy's server certificate along with the certificate authority (CA) that signs it. It then adds the CA to the tunnel with a setup token, which allows Anthropic to verify the certificate. Scheduled runs of the component renew the certificate.